A chess-coaching app's agent analyses each game by itself and sometimes asks a second model for an opinion partway through. That second model was the lone entry in its `coordinator` list. The developer is moving to the newer format and does not want the coach to turn into a team manager.

In Claude Managed Agents (beta), that lone entry is an advisor, a model the agent consults mid-turn. An agent whose list held nothing else does its own work, so on `multiagent_20261001` it keeps the advisor and has both delegation and dynamic workflows switched off:

```python
multiagent = {
    "type": "multiagent_20261001",
    "advisor": {"type": "enabled", "model": advisor_model},
    "subagents": {"type": "disabled"},
    "workflows": {"type": "disabled"},
}
```

Both disabled members are written out, because a type change replaces the whole block and omitted members take their defaults; workflows default to on. One `agents.update()` carries it. Advisor models are not available on Amazon Bedrock.